**One customer isn't on Anthropic's list but meets criteria Anthropic approved for us in writing. What value marks them for ZDR, and will it wipe other attestations?**

Use the `policy` form. Update the end customer's user profile on the Claude API with `POST /v1/user_profiles/{id}` and set `efs_edc_20261119` inside `policy_attestations`:

```json
{"policy_attestations": {"efs_edc_20261119": {"type": "policy"}}}
```

A customer matched on the eligibility list gets the `list` form instead, naming the version you matched against:

```json
{"policy_attestations": {"efs_edc_20261119": {"type": "list", "eligibility_list_id": "elst_..."}}}
```

Other keys in `policy_attestations` stay as they are. Both forms mark the customer as eligible for zero data retention (ZDR) and need the `platform-efs-attestation-2026-11-05` beta header. If your organization has to name a list version, the `policy` value returns a `400`.